Protocols often permit a message type only once a transition has happened, such as the version being agreed, keys being exchanged, a channel being opened or a session being bound. An implementation may nonetheless process the message before that point. The Claude Security plugin's attack-surface-analysis skill, in its Early Reachability Audit stage, classes the code path involved as early against the protocol state boundary.